Power users who become "like Galileo," working across domains far beyond one specialty, are how Rakuten's General Manager of AI for Business, Yusuke Kaji, pictured the effect of one Anthropic product. In his account, its agents handle long-running tasks and produce apps, proposal decks and spreadsheets inside sandboxed environments, and Rakuten can scale safely without having to build the agentic infrastructure itself. The product he was describing, in Anthropic's Rakuten case study, is Claude Managed Agents.